A trade-off that was accepted early and now limits the project, a better approach that has since appeared, or an original ecosystem that is shrinking can each push a team to move its code to a new language. All three are shifts in the landscape since the codebase was first built. This account of why migrations start comes from Anthropic's July 2026 guide to large-scale code migrations with Claude Code.